**Q: Zoom Video SDK join fails with "Invalid signature". Fix?**

Regenerate the signature server-side. That is the solution given in the Video SDK troubleshooting reference of the Zoom plugin, a partner-built Claude plugin in the anthropics/knowledge-work-plugins repository. The reference lists "Invalid signature" among the errors for a failed session join and names the possible cause as a JWT (JSON Web Token) that is malformed or expired. The same fix is listed for both cases, whether the token is badly formed or has expired. The reference handles this error separately from "Auth failed", which it ties to invalid SDK credentials, and "Session not found", which it ties to a topic mismatch.